`invite`, `theme`, `feedback`, `troubleshoot`, `subsession` and `playback` are Zoom Video SDK UI Toolkit components that work without a paid plan, according to the partner-built Zoom plugin for Claude. With `invite`, users invite others via link, and `theme` offers theme color selection. The `feedback` component is a session feedback form, while `troubleshoot` provides Zoom Probe SDK troubleshooting. A breakout rooms button comes from `subsession`, and `playback` handles media file playback.